**What regulated firms require, and where Claude stands**

Regulated financial firms require certain enterprise controls from the tools they adopt. Anthropic names five examples in its guide to Claude for the financial industry: ISO/IEC 42001:2023 certification, custom data retention, audit logs, SCIM and single sign-on (SSO). By Anthropic's account, these controls underlie every part of the Claude ecosystem for financial services, from its connectors and plugins to its partner MCP apps and ten pre-built agent roles.